Four different situations get a vault call rejected when it comes from a `limited` cloud sandbox in the Claude Managed Agents beta. Validating an `mcp_oauth` vault credential ends in status 400. The other three end in 403: the API key belongs to another organization, a vault credential request sets something disallowed in `auth` (`Auth` in the C# and Go SDKs), or the request creates or updates a vault or vault credential. The Claude API words each case differently, so the message tells them apart. All four are sandbox-restriction errors, fixed by moving the call out of the sandbox.